**The `archive` part**

`archive` is the one and only form part that `validate_archive` accepts in its `multipart/form-data` body, and it must be a file part with a file name. This Claude Enterprise Plugins API endpoint expects a `.zip` of the marketplace directory no larger than 32 MB, compressed with DEFLATE or STORE and nothing else. Files may sit at the archive root or inside one wrapping folder, the layout a Git host's download produces. With the Python SDK, pass a file opened in binary mode:

```python
client = anthropic.Anthropic()

with open("marketplace.zip", "rb") as archive:
    report = client.organization.plugin_marketplaces.validate_archive(archive=archive)
```